**The model check's rule for eligible readers**

Under the model check, which the Claude API applies to `thinking` blocks replayed from earlier turns, a block has two kinds of eligible reader. One is the model that produced it. The other is any member of a fixed set of other models. For example, Claude Fable 5.1 reads blocks from Claude Opus 5 and Claude Fable 5, while those two older models cannot read blocks from Claude Fable 5.1.